Writing TypeScript types for a recipe-scaling app, a developer declared the assistant's model setting as plain text. A teammate now asks for a place to set how much effort or speed the model runs with, and the plain text has nowhere to hold it.

The CreateAgent request in Claude Managed Agents (beta, header `managed-agents-2026-04-01`) accepts two forms for its required `model` field. The short form is a bare string:

```json
{ "name": "Recipe scaler", "model": "claude-opus-5-6" }
```

The long form is an object shaped `{id, speed?, effort?, inference_geo?}`. The model name moves into `id`, and `speed`, `effort` and `inference_geo` are optional keys beside it:

```json
{ "name": "Recipe scaler", "model": { "id": "claude-opus-5-6" } }
```

The app's type should therefore allow either a string or that object. Whichever form is chosen, `model` cannot be left out when calling `client.beta.agents.create` in the TypeScript SDK.